`PR Steward didn't start: only someone with write access` is a comment that Claude Code's PR Steward posts on a GitHub pull request when it doesn't start. The fix is for a person who has write access to add the `claude-pr-steward-watching` label or to comment `@claude steward`. A second comment, `Claude PR Steward couldn't start, so it isn't watching this pull request`, calls for another attempt with either the label or the command.